"Restrict verified-domain connectors to your enterprise" applies to a specific set of supported Claude connectors, for which it blocks accounts outside the Enterprise organization from connecting with a verified-domain email address. On the Claude Enterprise plan, the current list appears in Organization settings > Organization and access. Admins who want a connector that isn't listed can contact Anthropic's support team to request it.